`ant__` at the start of a custom tool's name has two consequences for a Claude Managed Agents agent that already stores such a tool. (Custom tools are the ones your application executes.) First, the only update that the agent accepts is one that sends `tools` with that tool left out. Second, creating a session that would run with the tool is refused with a 400. For an agent holding `ant__lookup`, for example, the way forward is an update whose `tools` no longer includes it.